**Checklist time: what has to be true before user profiles will work for Claude on Amazon Bedrock's `bedrock-runtime` endpoint?**

Two conditions apply. First, the model you call must be one that accepts a user profile ID, because support on `bedrock-runtime` covers only those models. Second, the ID has to travel in the request body. A header is the wrong place for it on this endpoint.

User profiles are a supported feature of `bedrock-runtime`, the endpoint behind the `InvokeModel` and `Converse` APIs, so no substitute pattern is needed. If you have existing code that sets the user profile ID as a header, move the value into the body, then confirm that your chosen model is among those that accept the ID.